**Developer → Export Configuration Template…** in Claude Desktop saves a configuration template, a value-free list of the settings a device management tool can set for the app. Turn on **Help → Troubleshooting → Enable Developer Mode** first, from the macOS menu bar or, on Windows and Linux, from the application menu ☰ in the top-left of the sign-in screen. The window opens with every checkbox selected. Clear the ones you don't need, export, and choose where to save the file.